Embedding a Zoom meeting with the Meeting SDK on the web involves two official Zoom repositories, according to the curated list in the Zoom plugin of Anthropic's knowledge-work-plugins repository. For a Web SDK sample that shows Component View as well as Client View, the repository is `meetingsdk-web-sample`. For the NPM package that does the embedding, the repository is `meetingsdk-web`. Both are published under github.com/zoom.